**Why can't I find `color` or `gridRows` on the `context_usage` object? I've used `SDKControlGetContextUsageResponse` before and expected the two types to match.**

They are different types in the TypeScript Agent SDK. The `context_usage` property, found on the assistant message that delivers a `/context` result, has the type `SDKContextUsage`. That type is limited to the data needed to render the usage breakdown and, unlike `SDKControlGetContextUsageResponse`, leaves out display fields such as `color` and `gridRows`. If you draw the breakdown from `SDKContextUsage`, your own code decides the colors and the layout. The type is exported from Agent SDK v0.3.232 onward.